Someone who mentions that their head hurts and wonders whether coffee is to blame can end up with a headache logged, along with the time and a likely trigger, without filling in any form. Severity is inferred from the person's wording, set against their usual way of speaking, which the app learns. This sidesteps the manual logging that patients tend to give up on. The feature is the automatic symptom tracking that Juno, a chronic illness assistant, built with Claude Haiku.